**Web search availability on cloud platforms**

Claude's web search tool, the server tool named `web_search` that lets Claude search the web while working on a request, is not offered on every cloud platform. Being able to use Claude through a given cloud platform doesn't guarantee that the tool is available there. A developer who plans to rely on web search should confirm that the platform they use offers it before building around it.